**Controlling when a Claude Code release reaches developers**

An administrator who routes Claude Code through an LLM gateway (a service that passes requests on to a model provider) often wants upgrades to happen on a chosen schedule, since a release can alter behavior that the gateway doesn't set. The approach is to hold developers at a version that has already been tested. Two settings do this. The pin is `requiredMaximumVersion`, and an organization that ships Claude Code to developers through its own distribution channel can use `DISABLE_UPDATES`.